**Checklist, please: what makes a reply to Claude's desktop calls valid?**

For a Messages API turn that uses `computer_toolset_20260801`, the reply must meet four conditions:

- It is a single new `user` message.
- It contains one `tool_result` for every `tool_use` block in Claude's turn.
- Each result points to its call through `tool_use_id`.
- Each result repeats the `toolset_name` of its call.

One result looks like this:

```json
{"type": "tool_result", "tool_use_id": "toolu_01HqCF3nJ4Vzr8sTkPZ2wxYA",
 "toolset_name": "computer", "content": [{"type": "text", "text": "OK"}]}
```

The last condition is enforced. A result for a member tool (one of the toolset's actions, such as `left_click`) is rejected if `"toolset_name": "computer"` is missing. It is also rejected if it names a toolset other than the one on its `tool_use` block.